**I assumed the solstone connector is read-only, so Claude can't put anything into my journal. Correct?**

No, Claude can add notes too. The solstone connector lets Claude work from your journal in solstone, the open-source personal journal platform, and that includes saving things for you. When you ask Claude to remember something, it saves a note in your solstone journal. For example, if you tell Claude to remember a decision on a project, the result is a note stored in that journal. The connector's tool list includes `save_memory` and `recall_memory` alongside tools such as `search` and `fetch`.